**Our support agent's toolset shifts as a ticket progresses. Must we pay for a cold cache every time?**

*We either freeze the tool list or re-process a huge prefix. Is there a third choice?*

There is, in beta: mid-conversation tool changes on the Claude API let your application add or remove tools between turns while the cached prefix survives. Ordinarily `tools` is fixed for a conversation's lifetime, since it forms the very front of the prompt prefix and editing it invalidates the entire cache.

Send the beta header `inline-tools-2026-09-15` or `mid-conversation-tool-changes-2026-07-01` (the only option on Bedrock Mantle and Vertex). Supported models are Claude Opus 4.8, 5, 5.5 and 5.6, Claude Fable 5, 5.1 and 5.2, Claude Mythos 5, 5.1 and 5.2, Claude Sonnet 5.5 and 5.6, and Claude Haiku 5.5. Claude Sonnet 5 is excluded.